Aquarium hobbyists troubleshoot cloudy water with a chat helper on Claude Fable 5.1. Its developer shortens long sessions in her own code, and her summaries record only the tank's present state. Afterward the helper proposes a filter change the user tried and rejected days ago.

The recommended instruction for client-side compaction (summarizing in your own code) keeps how the work went, along with where it stands. Four of its six items apply:

```text
(1) any difficulties or problems that came up, and how they were handled or resolved; (2) any possibilities, options, or approaches that were raised, tried, or set aside, and why;
(4) exactly where things stand now — what has been covered, settled, or completed so far; (5) anything still open, unresolved, promised, or expected to happen next;
```

Item 2 is the one her prompt lacked: it asks for the abandoned filter idea and the reason it was dropped.